A pub-quiz generator trims Claude's output in code, slicing off everything after the word "END" or "STOP". The developer would rather have generation halt at those words and also learn which one appeared.

The Claude Messages API does this with the `stop_sequences` parameter, a list of custom strings that end generation. When Claude emits one, `stop_reason` is `"stop_sequence"`, and a separate `stop_sequence` field holds the string that fired. With the Python SDK:

```python
response = client.messages.create(
    model="claude-opus-5-6",
    max_tokens=1024,
    stop_sequences=["END", "STOP"],
    messages=[{"role": "user", "content": "Write quiz questions, then say END"}],
)

if response.stop_reason == "stop_sequence":
    print(f"Stopped at sequence: {response.stop_sequence}")
```

The request parameter is plural and the response field is singular. Checking `stop_reason` first matters, because the response could have ended for another reason, such as `max_tokens` or `end_turn`.